**Addressing and authenticating a Salesforce REST call**

To reach a Salesforce org over REST, a caller joins the instance URL to a versioned path and presents a bearer token. With the Spring '26 release, which is API version `v66.0`, the base address looks like this:

```
${SALESFORCE_INSTANCE_URL}/services/data/v66.0/
```

The token travels as `Authorization: Bearer ${SALESFORCE_ACCESS_TOKEN}`, and any call that sends a body adds `Content-Type: application/json`. The general form of the path is `/services/data/vXX.0/`. These conventions come from `salesforce/skills/salesforce-api/references/api.md`, the endpoint and SOQL reference in the salesforce plugin of Anthropic's claude-tag-plugins repository on GitHub.